Two engineers at a hotel booking company feed identical help articles to `claude-sonnet-5-5` through the Claude API. Priya's references quote sentences, while Owen's quote entire articles, and each suspects the other has a bug.

Neither does. In the citations feature, which returns references to supplied text, the document type affects citation behavior and granularity. Priya sends plain text documents, which are chunked into sentences automatically, so citing happens at sentence level. Owen sends each article as one chunk in a custom content document, so the whole article gets cited. The `source` values differ in the Anthropic Python SDK, with `body` holding an article:

```python
# Plain text: sentence-level citations
priya_source = {"type": "text", "media_type": "text/plain", "data": body}

# Custom content, one chunk: whole-article citations
owen_source = {"type": "content", "content": [{"type": "text", "text": body}]}
```

Both go in a `"document"` block with `"citations": {"enabled": True}`. The team picks whichever size of quote suits its interface.